# Glossary: embedding vocabulary for Claude Platform developers

**Text embedding.** A set of numbers that stands in for a piece of text, so that a program can measure how similar two texts are in meaning. Search, recommendations, and anomaly detection are common tasks built on that measurement.

**Embeddings provider.** The vendor whose model produces the vectors. For an application built on the Claude API, this is an outside company, since Anthropic does not offer an embedding model of its own. Voyage AI by MongoDB is one provider, with a wide variety of models and capabilities: it makes rerankers as well as general-purpose, multimodal, contextualized, and domain-specific embedding models.

**Customization.** A provider's options for continuing a model's training on private data, or for specializing a model to a very specific domain. It can improve performance when the text uses a unique vocabulary.

**Contextualized chunk embedding.** A vector for one chunk of a document that also captures the context of the full document, so the developer does not have to augment chunks with metadata by hand. Voyage AI's `voyage-context-4` produces these vectors and is optimized for general-purpose and multilingual retrieval quality. Its previous generation is `voyage-context-3`. Both are called with `contextualized_embed()`.

**`enable_auto_chunking`.** The setting that decides the token limit of those two contextualized models. When it is `true`, the limit is 120,000 tokens. In any other case, all inputs together can't exceed 32,000 tokens.

**Reranker.** A model that receives a query plus a list of documents and gives the documents back ordered by relevance to the query. Voyage AI's rerankers are called with `rerank()`. Among them, `rerank-3` has the highest accuracy and is the recommendation for most applications.